**Session budget: a pause point that spend can pass**

A session budget in Claude Managed Agents (beta) marks the spend, counted at public list prices, at which the session and every one of its threads pause. It is not a hard ceiling. Requests that were already under way when the cap was reached can complete, and their tool calls still run, so the final total may land above the cap. The budget also places no restriction on what the agent does while its spend is still below that amount.